Holding `git push` and putting a question to the user in the terminal is the behavior Anthropic chose to illustrate Claude Code mods, the small TypeScript functions that change how Claude Code behaves. The illustration in Anthropic's announcement depicts a mod that does this, and the question it raises in the terminal is called "Push guard".